A Claude Code runner that exits right at start and complains about its proxy address needs three things checked. The flags `--proxy-authorization-command` and `--proxy-authorization-file` have to go, because neither works alongside that address. The runner requirements have to be met. The address itself, which the runner's image or the `spawn-runner` hook passes, needs an `https://` start and must leave out any user name or password. That address is the runner's Agent Proxy URL for the self-hosted Agent Proxy.